A plant-care app sends Claude a handful of short questions about wilting leaves each hour. Its developer downloads the company's spending figures, sees enormous volume, and nearly rewrites the whole app in a panic.

Those figures came from the Usage and Cost Analytics API, whose reports cover the entire organization rather than one application. Before treating them as the plant app's spend, the developer should run two plausibility checks against the code. First, the models in the report should be the same ones the app calls. Second, the token volume should be a believable order of magnitude for the app's traffic.

When either check fails, the report is blending in other work. The fix is to reconcile it against an estimate made from the code and narrow the reads with `products[]`, plus `api_key_ids[]` or `workspace_ids[]` where the app has its own key or workspace.